**Lab exercise: validating a printed workflow against its run**

*Background.* A Claude Managed Agents (beta) agent wrote a dynamic workflow, and the run that executed it has ended. With the work done, you sent this `user.message`, which is a paid turn:

```text
Print the workflow that you started the run with, word for word, in one code block. Do not start another run.
```

The reply is regenerated from the agent's context. It is the agent's copy of the workflow, not a record of what ran, so it needs a check against the run's own events.

*Task.* Copy the phase names from the printed workflow into one list, and the phase names from the same run's `workflow_run.created` event into another. Compare them in plain Python:

```python
printed = [
    "Collect supplier quotes",
    "Compare every quote against last quarter's pricing and flag the outliers",
]
from_event = [
    "Collect supplier quotes",
    printed[1][:64],  # stands in for the shortened name in the event
]

matches = [name[:64] for name in printed] == from_event
print(matches)  # True
```

*Question 1: why slice to 64?* `workflow_run.created` cuts names to 64 characters. The second phase name is longer than that, so a direct comparison would report a false mismatch.

*Question 2: the session had two runs. Which event is the reference?* Use the `workflow_run.created` of the run under study, because every run has its own workflow.

*Question 3: the printed copy lists a phase called "Rank suppliers" that the event lacks. What follows?* The names don't match, so the workflow counts as not obtained. Report that, set the printout aside, and base further analysis on the run's events and threads.